**Who sets up Claude Tag**

Claude Tag's access and channels can be set up only by an organization's Primary Owner or Owner. The Admin role cannot do it. Moving over from the earlier Claude in Slack depends on the same roles: a Primary Owner or Owner opts the organization in. Claude Tag is the Slack integration in which people tag @Claude to hand it real work, and it is in beta on Team and Enterprise plans.